**Finding which Claude Code skills lost pre-approval under managed-only rules**

A permission prompt for a tool that your skill lists in `allowed-tools` can be a sign that your organization has set `allowManagedPermissionRulesOnly`. That managed setting makes Claude Code skip the field, and for personal and project skills it takes v2.1.282 or later. Claude Code can name every skill affected up to this point in the current session. To see that list, run `/status`.